# Handover memo: PHP, TypeScript and C# clients after the `2026-10-21` upgrade

To the engineer taking over our three Claude API clients: each now uses the SDK version that sends API version `2026-10-21`. In these versions every role (user, assistant, system) has its own message type in place of a single `MessageParam` type. These notes explain why the message code looks as it does.

**PHP storefront.** We write messages as arrays, so those lines didn't change. Leave the `'role'` key in each array, because it is still needed. If you switch to objects, look in `Anthropic\Messages` for the classes and in `Anthropic\Beta\Messages` for the beta classes.

**TypeScript dashboard (`@anthropic-ai/sdk` v1).** It reads beta messages. This line is deliberate:

```typescript
const types = Array.isArray(message.content) ? message.content.map((block) => block.type) : [];
```

Don't turn it back into a `typeof … === "string"` test. The `content` of a `BetaMessageParam` can be `undefined`, and a string test lets that value through to `.map`. For the same reason, helpers that handle only user or assistant content are typed with `BetaMessageContentParam`, not with `BetaMessageParam["content"]`, which includes `undefined`.

**C# worker (`Anthropic` v13).** In v12 we set `Role` and `Content` on `MessageParam` directly. Both are still readable on the union, but neither can be assigned. Code that rewrites a message therefore does it in two moves: it gets the role's class with `TryPickUser`, `TryPickAssistant`, `TryPickSystem`, `Switch` or `Match`, and then applies `with` to that class. The result converts back to `MessageParam` implicitly.